Every quarter, Tomás, a marketing coordinator at a furniture company, pastes the same long explanation of fonts, colors and tone into a chat with Claude before asking for a brochure. He wants a way to set those rules down once and have the job done the same way each time.

Skills are made for this. Anthropic's anthropics/skills repository describes them as "folders of instructions, scripts, and resources that Claude loads dynamically to improve performance on specialized tasks." They teach Claude how to complete specific tasks in a repeatable way. The repository's README names three kinds of use: creating documents with a company's brand guidelines, analyzing data using an organization's specific workflows, and automating personal tasks.

Tomás's need matches the first. He would put his brand rules and related resources in a folder with a `SKILL.md` file, which holds the instructions and metadata that Claude uses.